Transcripts can't be counted on retroactively in the Enterprise Frontier Safeguards beta on Claude Platform on AWS. If one organization feature is off when a request is sent, that request might never have a Transcript, even once the feature is enabled. That feature is the Compliance API. During workspace setup, open a second tab, go to the Claude Console's Compliance page, and confirm that its toggle is on before the first request. Leave it on from then onward.